**Why a request carries no `traceparent` header**

While inspecting outgoing traffic from a hotel-booking bot, a developer notices that calls to the Claude API lack the `traceparent` header, which carries OpenTelemetry trace context.

The Anthropic SDK writes such headers on every request using the application's propagator, the OpenTelemetry component that puts context into headers. What gets sent therefore depends on what the application registered. When `traceparent` is absent, the remedy is to register the W3C trace context propagator with OpenTelemetry.

The same mechanism governs baggage, a set of key-value pairs in the W3C `baggage` header. If the registered propagator writes baggage, the SDK forwards it to the API along with the trace context, and that is how end users can be identified in traces. A developer who wants trace context sent without baggage registers the W3C trace context propagator and no other.